Sofia builds internal admin tools in Ruby. One tool downloads every workspace and then discards those unrelated to a handful of user profiles. Another guesses which plugin a skill belongs to by comparing names.

Anthropic Ruby SDK 2.18.0, released on 2026-12-07, addressed both workarounds. It added a `user_profile_ids` filter to list workspaces, so the first tool can pass the profile IDs in the list request. It added `plugin_id` to organization skills analytics, so the second tool can read the plugin's ID from the analytics data.

Two additions in that release concern error handling. Workspaces gained the `storage_capacity_reached` error code, and the eligibility list methods of beta user profiles gained typed errors. Sofia should upgrade to 2.18.0 or later and add those cases to her tools' error handling.